**Protected health information and EFS workspaces**

Protected health information (PHI) disqualifies a workspace from Enterprise Frontier Safeguards (EFS), which is in beta on Claude Platform: a workspace that handles PHI must not be moved to it. EFS is not covered under a Business Associate Agreement (BAA). Some organizations that already have EFS access also meet a required checkbox about PHI in the Claude Console. It appears for those with both a BAA and a Legacy Zero Data Retention (ZDR) arrangement with Anthropic, each time EFS is turned on for a workspace.